# Choosing an activity type for MCP and Claude Meetings questions

The Compliance API endpoint `GET /v1/compliance/activities` accepts an `activity_types[]` filter, which cannot be combined with `exclude_activity_types[]`. Picking the right type starts with the question being asked.

**"Who edited this MCP server's configuration?"** Filter on `mcp_server_updated`. Read `actor` for who did it, and `mcp_server_id` with `mcp_server_name` for which server. The record may also include `id`, `created_at`, an `attestations` array, `organization_id` and `organization_uuid`.

**"Who restricted one of that server's tools, or removed the restriction?"** That is `mcp_tool_policy_updated`, recorded whether the permission restriction was set or cleared. Besides the actor and the two server fields it has `tool_name`, and optionally `max_permission`, `action` and `attestations`.

**"Was someone turned away when starting or stopping the Claude Meetings assistant?"** Refused requests of either kind appear as `meeting_assistant_access_failed`. The `reason` field takes one of six values: `external_attendees`, `feature_disabled`, `not_authorized`, `restricted_org`, `unverifiable` or `unspecified`.

**"When was the assistant started for a meeting?"** Use `meeting_assistant_started`. It marks a start on a member's behalf, with the assistant due to join as a separate participant and write its notes to a Claude project. The run is identified by `meeting_assistant_id`, a tagged ID that looks like "mtas_01HX...".

**"What happened after the start?"** Look at `meeting_assistant_updated`. It covers joining, failing to join, leaving, requests to pause or resume, and instructions about treating an external guest as a colleague. These map to the `action` values `joined`, `join_failed`, `ended`, `paused`, `resumed`, `guest_trusted` and `guest_trust_removed`, with `unspecified` also possible.

**"Did a member or the service stop it?"** The answer is in `meeting_assistant_stopped`, where a missing `cause` means a member stopped it from the app.